One additional model request is the price when the Claude Managed Agents (beta) server nudges a thread that has read a script's output and gone quiet toward the primary thread. The server can do this once. The quiet thread's final reply is delivered only after its turn is over, although nothing stops it from sending a message earlier. This is how subagent replies behave in sessions that use async tools.